Raj builds internal tools for an energy consultancy and has two requests on his desk. One is a glossary pop-up that defines industry terms in two sentences. The other is a tool that drafts regulatory responses. He wants one rule for picking a Claude model for each.

The rule is that the right Claude model is the cheapest one whose output you would actually ship. For the two-sentence definition, Claude Haiku 4.5 (`claude-haiku-4-5`) is plenty. For drafting a regulatory response, the same comparison would probably end on Claude Opus 5 (`claude-opus-5`).

The evaluation has the same shape both times. Raj sends representative examples from each workload through the Claude API, changes only the `model` parameter, works upward from Haiku through Claude Sonnet 5 to Opus, and stops at the first model whose output he would ship.